Weeks ago, Kwame told Claude Code to always allow a certain command, and now he wants to withdraw that approval. He works in VS Code on a mobile app and cannot remember where the choice was saved.

The choice is a permission rule, and the Claude Code extension for VS Code can show it. Version 2.1.269 (September 11, 2026) added a Permission rules dialog that lists permission rules and adds or removes them in user, project, and local settings. Kwame opens the dialog, finds the rule in the list, and removes it. He can add a narrower rule from the same dialog.

Three kinds of rule stay read-only there: startup-option rules, session-only rules, and managed rules. If the rule Kwame is looking for is one of those, the dialog will not let him remove it.